NumbersGame Ramp, the read-only Claude marketplace plugin for viewing clients' Ramp businesses, lists 16 tools. Two of them have names starting with `list_ramp_`: `list_ramp_businesses` and `list_ramp_entities`. The other fourteen start with `ramp_`, and they include `ramp_find_unsynced_bills`, `ramp_explain_unsynced`, `ramp_find_problems` and `ramp_spend_summary`. Accounting firms use the plugin to read Ramp spend next to a client's QuickBooks Online or Xero books.